The Claude Compliance API local session messages endpoint, which returns transcripts of sessions on users' machines to Claude Enterprise organizations, sorts messages oldest first by default. Passing `order=desc` reverses the order. Pagination uses the `page` parameter and the `next_page` response field, and `limit` defaults to 100 with a maximum of 1,000. A page can end early when the response reaches its size limit, so keep paginating until `next_page` is `null`.